**Q: I run Claude Code on a Linux box over SSH with no display. How am I supposed to finish an MCP OAuth login without a browser?**

Use `claude mcp login <name>`. The command detects when no local browser is available, such as during an SSH session or on Linux without a display server, and prints the authorization URL instead of trying to open a browser.

```bash
claude mcp login sentry
```

Open the printed URL on your local machine and log in to the MCP (Model Context Protocol) server there. Then copy the full redirect URL from your browser's address bar and paste it back at the prompt. That paste step needs an interactive terminal, so connect with `ssh -t`.